**Q: I've seen prerequisite mappings for math standards. The Learning Commons Knowledge Graph has the same thing for social studies, doesn't it?**

Not according to Anthropic's `k12-lesson-differentiation` skill. Its social studies reference states that, unlike for math, the Learning Commons Knowledge Graph does not provide explicit prerequisite mappings for social studies standards. To fill that gap, the skill relies on two stable defaults that it says apply to nearly every social studies lesson. One is content vocabulary, the specific terms students need to access the lesson's sources and tasks. The other is sourcing as a taught routine, meaning the practice of asking who produced a source, why, and under what conditions. Rule R3 grounds below-level scaffolds in these two prerequisites.